**I was under the impression that `autoPager()` is the only way through a batch list in Java. Can't I handle each page as a unit?**

You can. Besides auto-pagination, the Anthropic Java SDK supports manual pagination through three methods on page objects such as `BatchListPage`. `items()` gives the results on the current page, `hasNextPage()` tells you whether another page exists, and `nextPage()` requests it.

```java
import com.anthropic.models.messages.batches.BatchListPage;
import com.anthropic.models.messages.batches.MessageBatch;

BatchListPage page = client.messages().batches().list();
while (true) {
    for (MessageBatch batch : page.items()) {
        IO.println(batch);
    }

    if (!page.hasNextPage()) {
        break;
    }

    page = page.nextPage();
}
```

Choose this form when your code needs the individual pages and wants to request the next one itself. `autoPager()` suits the case where you want every item across all pages and don't care where the page boundaries fall.